**Our dependency inventory lists the Anthropic TypeScript SDK as MIT. Still accurate after moving to 1.0.0?**

No, that entry needs updating. The Claude client SDK and `ant` CLI versions released on October 21, 2026 were licensed under Apache 2.0 instead of the MIT License. TypeScript SDK 1.0.0 is one of them, along with Python SDK 2.0.0, C# SDK 13.0.0, Go SDK 2.0.0, Java SDK 3.0.0, PHP SDK 1.0.0, Ruby SDK 2.0.0, and `ant` CLI 2.0.0.

Check your code during the upgrade as well. These versions send API version `2026-10-21` by default, and they also included breaking changes that don't depend on the API version. Handling the new API version alone does not cover those SDK and CLI changes.